**Questions and answers: how srt checks its Windows network fence**

*What is being checked?*
On Windows (alpha), Anthropic Sandbox Runtime (srt) fences the `srt-sandbox` account with machine-wide Windows Filtering Platform filters at each of `FWPM_LAYER_ALE_AUTH_CONNECT_V4/V6`. One filter permits loopback destinations in the proxy port range (default `60080–60089`). Another blocks every connect whose token is the sandbox account, including connects from an AppContainer process started under it. A third filter exists only after an install with `--allow-loopback`, and it permits loopback destinations on every port but one.

*How often does the check run?*
`initialize()` probes the fence in every session by making connects as the sandbox account.

*Which results stop the sandbox from starting?*
The probe connects with the account's own token and under copies whose integrity level has been lowered. Each lowered copy is tested twice, once on a socket created before the token is assumed and once on a socket created after. `initialize()` refuses to start if any of these connects gets out.

*What does `lowered-integrity-unprobed` mean?*
The connects are made under the token that a sandboxed command gets. When that token does not allow a lowered copy to be assumed, srt reports the attempt as not made, under this residual name, and does not count it as a failure.

*Can a connect get out while the session still starts?*
It can in two cases. The probe also connects while impersonating the anonymous token and under a deny-only copy of its token. Neither is fenced, and both are reported rather than refused.

*What changes with loopback open?*
The connects that must be blocked are aimed at the single loopback port that stays blocked. One extra connect, to a loopback listener that the library binds for the probe, must succeed.